Priya runs infrastructure for a small logistics company and keeps its setup in Terraform. She wants her configuration to see which skills exist on the Anthropic side, so that she doesn't have to copy the details in by hand.

The Anthropic Terraform provider has a data source for this, `anthropic_beta_skills`. A data source is a Terraform block that reads information. This one lists skills and returns them in a read-only attribute called `items`, which is a list of objects.

```hcl
terraform {
  required_providers {
    anthropic = {
      source = "anthropics/anthropic"
    }
  }
}

data "anthropic_beta_skills" "all" {}

output "skills" {
  value = data.anthropic_beta_skills.all.items
}
```

Running `terraform init` installs the provider from the Terraform Registry. `anthropics/anthropic` is its only official source address. The provider is public beta software, and Anthropic warns that breaking changes may require Priya to update her configuration.